The agent-loop lever for multi-turn Claude API agents has two aims: fewer model calls, and calls that overlap. It exists because every call pays its own time to first token (TTFT), the wait before the model's first output. Across a multi-turn task, the number of calls is often the dominant term in total latency, and agent-loop efficiency targets that term directly.